# Decision guide: should an Agent SDK session have the task-tracking tools?

The task-tracking tools let Claude keep a written todo list in a Claude Agent SDK session. Four questions settle whether and how to turn them on.

**1. Which model runs the session?** On Claude Opus 4.7, Claude Sonnet 4.6, Claude Haiku 4.5 and earlier models, the tools are there by default. Every other model, including a model ID that Claude Code doesn't recognize, needs an opt-in for `TodoWrite`, `TaskCreate`, `TaskGet`, `TaskUpdate` and `TaskList`. This split applies in Claude Code v2.1.268 and later, which the TypeScript Agent SDK bundles from v0.3.268.

**2. Does the application read the todo tool calls?** Models newer than Opus 4.7, Sonnet 4.6 and Haiku 4.5 track multi-step work without a written list, so they need no opt-in to get through a long task. Opt in only when your code consumes the calls, either to log task activity or to draw a progress display.

**3. Which opt-in suits the configuration?**

| Method | What to watch |
|---|---|
| Name one of the tools in `allowedTools` (TypeScript) or `allowed_tools` (Python) | Naming one tool is enough. |
| List the tools in the `tools` option | The option restricts the session's built-in tools to those named, so your other built-in tools must be listed too. |
| Set `CLAUDE_CODE_ENABLE_TODO_TOOLS=1` in `env` | In TypeScript, spread `...process.env` to keep inherited variables. |

**4. Which tool names will the stream carry?** Wherever the tools are available, Claude Code provides the four Task tools: `TaskCreate`, `TaskGet`, `TaskUpdate` and `TaskList`. Setting `CLAUDE_CODE_ENABLE_TASKS=0` makes it provide `TodoWrite` in their place, and a handler written for one form has to match the form that the session provides.